The `/claude-for-msft-365-install:setup` wizard, which guides an enterprise admin through configuring and deploying the Claude Office add-in, ends with a logging action. After the deployment in the Microsoft 365 Admin Center, Claude is told to append two things to the setup log: the final manifest path and the assignment scope, meaning which users the add-in was assigned to. The log lives at `~/Desktop/claude-for-msft-365-install-setup.md`.